**If we connect Claude to HighQ, it could edit our matter files or see sites a user isn't allowed into, right?**

No on both counts, according to the HighQ plugin's listing on the Claude marketplace. The listing states: "Access is read-only and always follows your existing HighQ permissions." Read-only means Claude can retrieve and search HighQ data through the plugin but does not change it. Following existing permissions means that what Claude can reach for a given person is governed by the access that person already has in HighQ. The plugin's 18 tools match this: every name begins with `get_`, `list_` or `search_`.